Two shortcuts were proposed for a parts-catalog assistant sold to machinery dealers: read every dealer's approval from a single list call, or re-fetch only dealers whose record was recently modified. The Rust service could use neither.

On Claude Platform, a customer's Enterprise Frontier Safeguards (EFS) status is in `programs.efs` on their user profile. Listing user profiles returns that field as `null`, which appears as `None` in Rust and Python, `nil` in Ruby, and `Optional.empty()` in Java. The modified time doesn't help either: a status change doesn't always update `updated_at` (`updatedAt` in Java and PHP, `UpdatedAt` in C# and Go), so that field doesn't show which customers to check again.

The status is returned when one profile is retrieved:

```
GET /v1/user_profiles/{id}
```